**Q: Which tools in Claude's Miro connector deal with boards themselves, and which ones carry the "context" prefix?**

The Miro connector's listing on the claude.com marketplace names five tools in these two groups. Three begin with `board_`, and they are `board_list_items`, `board_create` and `board_search_boards`. Two begin with `context_`, namely `context_explore` and `context_get`.

```
board_list_items
board_create
board_search_boards
context_explore
context_get
```

These five are part of a list of 24 tools for the connector, which connects Claude to Miro to summarize existing boards or build new ones from scratch. The other tools cover diagrams, docs, images, tables, code widgets and comments.